**We throttle our remote session calls for that extra request budget. Same limiter needed for desktop sessions in the Compliance API?**

No. The second request budget applies to the remote session endpoints, which return sessions running in the cloud. The three local session endpoints, for sessions on Claude Enterprise users' machines, are outside it: `GET /v1/compliance/apps/sessions/local`, `GET /v1/compliance/apps/sessions/local/{session_id}`, and `GET /v1/compliance/apps/sessions/local/{session_id}/messages`. They are still rate limited, however. Each call to them counts against the shared Compliance API rate limit, and only against that limit. Your client therefore has one limit to account for on local calls and two on remote calls.